**Troubleshooting Claude Tag Bundles: Questions and Answers**

These answers concern Claude Tag Bundles in Anthropic's beta organization API, where `{bundle_id}` identifies one Bundle.

*Why are there two Bundles with the same name?*
Bundles may share a `display_name`, so each repeated Create Bundle request makes another one. Following a timeout or a 5xx error, wait briefly and list the Bundles before resending.

*Why is a session still following the old instructions?*
Running sessions keep the instructions they started with. A change made through Update Bundle reaches only the sessions that start after it.

*Why did other Plugins disappear when one was added?*
A POST to `/v1/organizations/claude_tag/bundles/{bundle_id}/plugins` replaces the whole list with `plugin_ids`. Read the identifiers with a GET on that path, then send the existing ones together with the new one. The added Plugin has to be available to the organization, whereas those already held can always stay. Null or an empty list clears the Plugins, and omitting `plugin_ids` changes nothing.

*Why is a GitHub repository absent from the Bundle's list?*
`GET /v1/organizations/claude_tag/bundles/{bundle_id}/repositories` reports write-access and read-only repositories by their current names. It excludes access to a personal account's repositories, as well as access that Claude's GitHub App cannot use now.

*Does updating the repositories remove that unlisted access?*
Update Bundle Repositories leaves alone any access that a read does not return, with a single exception. Adding `owner/*` removes access to a repository that Claude's GitHub App no longer reaches in that GitHub organization.